Skiers open a mountain resort's chat assistant the moment the lifts start, and the day's first question always gets a sluggish reply. The developer's workaround is to send a fake question at dawn and discard the answer.

The Claude API has a direct way to do this, called pre-warming the prompt cache (the stored, already processed opening part of a prompt). The app sends a request with `max_tokens: 0` at startup or on an interval. The API runs prefill, meaning it processes the input, writes the cache at the `cache_control` breakpoint and returns immediately. The first real skier then avoids the cache-miss latency.

No output tokens are billed, and there is no reply to throw away, which is why this replaces the older `max_tokens: 1` workaround. The call still costs money: the normal cache-write charge applies and is reported in `cache_creation_input_tokens`.